**`ChangeCampaign(id, channel?)`**

`ChangeCampaign` is one of eight Zoom Virtual Agent web methods listed by the virtual-agent skill of the Zoom plugin, a partner-built Claude plugin in anthropics/knowledge-work-plugins. Its listed signature is:

```
ChangeCampaign(id, channel?)
```

It takes an `id`, and the question mark shows that the `channel` argument is optional. The name starts with a capital C, which differs from the other listed methods, such as `endChat()` and `updateUserContext()`, whose names start in lowercase.